`Co-Authored-By: Claude Code` is the default commit trailer that Claude Code uses when the active model isn't a recognized Claude model. Version 2.1.251 made this change. An example of the case it covers is a third-party model reached through a custom `ANTHROPIC_BASE_URL`. The trailer reads exactly:

```
Co-Authored-By: Claude Code
```